**How many tools one search returns**

Up to five matching tools come back by default when Claude 4.5 or a later model uses the Claude API's tool search tool. Claude can change that cap to any integer between 1 and 10,000 by setting the optional `limit` field in its search input. That field sits beside the search text, which is named `query` under `tool_search_tool_bm25_20251119` and `pattern` under `tool_search_tool_regex_20251119`. Both appear in the `input` of the `server_tool_use` block that records the call, for example this JSON object:

```json
{ "pattern": "weather", "limit": 10 }
```